A finance officer opens a new cost spreadsheet and sees about 43,157 next to one organization's name. She reads it as dollars and starts drafting an alarmed message to the department head.

The number came from the Claude for Government Analytics API, read with a tenant usage key (beta), which reports usage and estimated cost across organizations. Each row in the response's `data` has a `cost` object with four fields:

```json
"cost": {
  "currency": "USD",
  "amount": "43157.180000",
  "list_amount": "43157.180000",
  "requests": 4698
}
```

`amount` is in US cents, so this row comes to about $431.57. The spreadsheet should divide by 100 before showing dollars. She should also know that `amount` leaves out usage on Anthropic-managed tiers, and that the figure is an estimated cost.